A product designer at a browser-based development platform finds the first-run screen of the bundled coding agent cluttered. She proposes hiding the option to sign in with a Claude account so that users see only one way to log in.

That change isn't allowed. A company that offers Claude Code in its own product must, unless it has mutually agreed otherwise with Anthropic, install and run Claude Code exactly as Anthropic publishes it. It may not remove, disable, or restrict any authentication method built into the program. The rule explicitly covers the methods that let a person sign in with a Claude account and those that let them use their own API key.

So her team drops the proposal, ships the unmodified Claude Code binary with all of its sign-in choices working, and confirms that the company has agreed to Anthropic's Commercial Terms of Service, which hosting Claude Code also requires.